**Fields of `user.tool_confirmation`**

`user.tool_confirmation` carries your decision on a Claude Managed Agents (beta) tool call whose `evaluated_permission` is `ask`. Its `tool_use_id` holds the ID of the tool call event, and `result` is either `"allow"` or `"deny"`. In Python:

```python
client.beta.sessions.events.send(
    session.id,
    events=[
        {
            "type": "user.tool_confirmation",
            "tool_use_id": event.id,
            "result": "allow",
        },
    ],
)
```

For a custom tool, an `"allow"` only grants permission. Execution still happens in your system, and the output has to be returned in a `user.custom_tool_result` event.